# Upgrade notes: your Python tool loop after `anthropic` 2.2.0

Python `anthropic` 2.2.0 is the first release with the message thread helper. Message threads are a beta feature of the Messages API in which the server keeps the conversation for a short time and each later request sends only new messages. The upgrade affects code that never mentions threads.

**What turns on by itself.** In a release that ships the helper, the beta tool runner uses a thread by default, provided the platform supports threads. Both conditions must hold.

**What you don't have to handle.** The runner's thread uses `continue_unthreaded`. Should the API return `thread_unsupported_request`, the runner sends the same turn again without `thread` and leaves the field off all remaining turns.

**What needs a code change.** `system` and `tools` are locked between turns while a thread is in use. Look for loops that add a tool or rewrite the system prompt partway through a run, and pick one fix for each:

1. Create a new runner at the point of change, which starts a new thread.
2. Disable the thread when the runner is created: `tool_runner(..., thread=False)`. The TypeScript equivalent is `toolRunner({ ..., thread: false })`.

**What to check before carrying history over.** A new runner that inherits the conversation under different `system` or `tools` values invalidates the `thinking` and `redacted_thinking` blocks already in it on these models: Claude Fable 5.2, Claude Mythos 5.2, Claude Fable 5.1, Claude Mythos 5.1, Claude Opus 5.6, Claude Opus 5.5, Claude Sonnet 5.6, Claude Sonnet 5.5 and Claude Haiku 5.5. The create request can then return a 400. Leaving every such block out prevents the error, and the model continues without that earlier reasoning.